**One vault, two narrowly scoped credentials**

A token that works only for slack.com and a token that can only read GitHub share a single vault. The first is exposed as the vault-substituted environment variable `$SLACK_BOT_TOKEN` and goes into `curl` calls to Slack's `conversations.history` and `chat.postMessage`. The second is a `static_bearer` credential used with the GitHub MCP server. This is how the agent in the Daily brief quickstart (anthropics/claude-quickstarts, on Claude Managed Agents) gathers its input and posts its brief.